**Q: Once my Claude Cowork scheduled workflow runs fine, I can stop looking at it, can't I?**

Anthropic's curriculum for Claude Cowork has you keep checking. It attaches a Discernment check, a question for evaluating Claude's output, to each level of use. For scheduled workflows and multi-step automations (the Lasting level), ask: when did you last verify this workflow still produces good work? The earlier levels have their own questions. At Basic level, which includes the initial prompt and output review, ask what would make the output wrong before you use it. At Middle level, which covers connectors, plugins and skills, ask whether the connector pulled what you actually needed or just what was easy to find.